**Migration checklist: from Claude Opus 4.6 to Opus 4.7 in Claude Code**

Several defaults changed between Opus 4.6 and Opus 4.7. This checklist, drawn from Anthropic's April 16, 2026 advice, is for anyone whose prompts or harnesses were tuned for the older model.

- **Check for a fixed thinking budget.** Opus 4.7 does not support Extended Thinking with one. It uses adaptive thinking, in which thinking is optional at each step and the model decides from context when to do more. It can answer simple queries quickly and skip thinking when a step gains nothing from it. Anthropic said the feature improved meaningfully in this release, with Opus 4.7 less prone to overthinking.
- **Retest the effort level.** Anthropic recommends experimenting instead of carrying an old setting across. Levels can be toggled within a single task to manage token usage and reasoning.
- **State any length or style you depend on.** Opus 4.7 is less verbose by default than Opus 4.6 and matches length to task complexity, with shorter answers to simple lookups and longer ones to open-ended analysis. Anthropic found that positive examples of the wanted voice beat negative "Don't do this" instructions.
- **Describe the tool use you want.** Opus 4.7 calls tools less often and reasons more, which in many cases gives better results. For more aggressive search or file reading, explain explicitly when and why the tool should be used.
- **Ask for parallel subagents if they help.** Opus 4.7 delegates to subagents less often by default. Anthropic's sample prompt tells the model to avoid a subagent for work it can finish directly in one response, such as refactoring a function it can already see, and to spawn several in the same turn when fanning out across items or reading multiple files.